**I deleted the Claude app, so my widget's scheduled task is dead too, right?**

Not necessarily. The scheduled task behind a custom Claude for iOS widget (in beta on Pro, Max, and Ultra) may keep running after you delete the app, sign out, or remove the widget from the Home Screen. Each run still counts toward your usage limits.

To stop the task, ask Claude to stop it, delete it under Scheduled, or delete the widget itself. The last option has two exceptions: deleting the widget doesn't stop a task that's in a project, and it doesn't stop a task you made yourself. For those, ask Claude or delete the task under Scheduled.